**Q: What's covered in Anthropic's unified Claude webinar for security teams?**

Anthropic lists four topics for "Unified Claude: Security and admins Q&A session", its on-demand webinar about migrating to unified Claude ahead of the deprecation of the separate chat and Cowork experience:

- How unified Claude simplifies the governance experience for admins.
- Why unified Claude makes it easier for end users to use Claude for work.
- How to run a security review for the unified Claude experience.
- The rollout timeline, together with what organizations can do now to prepare.

Admins and security teams are the intended audience, and the speakers are Anthropic's Amelia Pedone (Customer Success) and Abel Ribbink (Applied AI, Security).